# Incident review exercise: the agent that made one call instead of two

*A hypothetical scenario for teams using strict tool use on the Claude API.*

**Setup.** An agent on `claude-opus-5-6` has several tools marked `strict: true`, which holds Claude's tool inputs to each tool's JSON Schema. It also uses thinking, compaction at a token threshold and tool result clearing, the last two being context management features.

**Observation.** The team expected two tool calls in a response and found one. No error was reported. On another day, a response stopped with `schema_enforcement_failed`.

**Possible cause.** A strict call can fail in two ways: the input doesn't match the tool's schema, or the call names a client tool that isn't in the request. On models later than Claude 5.5, either failure can leave the response with fewer tool calls than expected and raise no error. Rarely, the response instead stops with `schema_enforcement_failed`.

**Secondary effects to look for.** Such a call can alter the remainder of the same request:

- Output tokens may seem unaccounted for, because thinking that the response never returns can count toward the output token limit.
- Thinking blocks may cease for the rest of the response.
- Compaction and tool result clearing might not run again until the next request is sent.

**Corrective actions.**

1. Treat `schema_enforcement_failed` as a signal to discard the whole response and run none of the calls in it.
2. Stop assuming a fixed number of calls per response, and stop treating the absence of an error as proof that every call arrived.
3. Remember that the schema guarantee holds only when the stop reason is `tool_use`.

Claude 5.5 and earlier models have separate structured outputs guidance.